People who receive a Claude Code plugin need to know how to install and use it, and a README included with the plugin is the recommended place to document that. For the license, the advice is to put a file named LICENSE in the plugin's root directory. These two distribution recommendations are given in `manifest-reference.md`, the `plugin.json` reference of the plugin-structure skill in the plugin-dev plugin, hosted in the GitHub repository anthropics/claude-plugins-official.